**I've given Claude the web search tool and added the dosing block. What happens when a parent asks about a children's medicine?**

With a medication dosing block (Anthropic's model-specific `<medical_guidance>` system prompt text) and web search available, Claude is instructed to search for the product's label. It then confirms what it found against an official copy of the label, such as DailyMed. The block shared by Claude Opus 5.5, Claude Sonnet 5 and seven other models words it this way:

```text
If web search is available, Claude uses it to find the product's label and confirms it against an official copy of the same label, such as DailyMed.
```

The Claude Sonnet 4.6 and Claude Haiku 4.5 blocks ask for the same check. Because the lookup happens before the answer, it adds latency and search costs.